A backend engineer has run a consolidation job over her agent's transcripts and now needs a script to find where the results landed. In Claude Managed Agents that job is called a dream, and it writes to a new memory store, separate from the one it read. The dream's `outputs` array contains that new store.

Anthropic's "Agents that remember" workshop (Code with Claude 2026) retrieves the dream with the preview `ant` CLI, filters `outputs` for the entry whose type is `memory_store`, and then lists what was written. `$DREAM` holds the ID returned when the dream was created.

```bash
MEM_OUT=$(ant beta:dreams retrieve --dream-id "$DREAM" --format json \
 | jq -r '.outputs[] | select(.type=="memory_store") | .memory_store_id')
echo "MEM_OUT=$MEM_OUT"

ant beta:memory-stores:memories list --memory-store-id "$MEM_OUT"
```

With the ID in hand, she can open the store in the Console and compare its file organization with her live store.